"Flip the retention switch and the error might go away," a teammate suggests to the developer of a game-dialogue generator. The developer had sent one trial request on the Claude API, through the workspace reserved for studios eligible for zero data retention (ZDR), to a model covered by the company's Platform Zero Data Retention terms. It failed with a `400` about the model's data retention requirement.

That result is expected until ZDR access is on: the test returns either a `404` or this model-specific `400`. The teammate's idea is the thing to avoid. Don't turn on 30-day retention in the eligible customers' workspace to clear the error. If the error continues, or if that workspace turns out to have standard data retention, contact the Anthropic account team.